**Confirming `autoModeClassifierModel` on one device**

`autoModeClassifierModel` sets the model for the built-in Auto mode safety check in Claude Desktop on 3P. To confirm it:

1. Quit and reopen Claude Desktop.
2. Start an **Auto mode** session on a model other than the one you set.
3. Have Claude call a connector tool. If Code shows a card with **Stop** and **Continue**, select **Continue**.
4. Check your provider's or gateway's logs for requests to the model you set.

If none appear, open `cli-diagnostics-log.txt` in the diagnostic report. A `verdict` line from your test means that your provider reviewed the action, which is expected.